How long does Anthropic hold on to a prompt and its response when you supply the storage? They are deleted promptly after the relevant response has been generated and both have been written to your bucket. This behavior applies to Enterprise Frontier Safeguards (EFS) on Claude Platform on AWS, where you bring your own storage and store your own data. EFS is in beta.